Creative, brand and marketing teams that need to make social content, ad campaigns, product videos, animated graphics or UI animations at scale use a motion design platform for that work. Jitter describes itself as that platform in its Claude marketplace listing, which names those three kinds of team as its users. The same listing offers a connector that links Claude to Jitter.